**Prevention, diagnosis, and recovery: three separate jobs for thinking block errors**

Applications that return Claude's thinking blocks to the Claude API in later requests are subject to a prefix check, which concerns the content that came before each block. A failed check produces a 400 `invalid_request_error` that opens with the location of the earliest failing block:

```text
messages.{i}.content.{j}: Invalid `signature` in `thinking` block. The block is bound to a different conversation. Remove the block, or set `thinking.block_binding.prefix_mismatch_behavior` to "drop_block".
```

**Diagnosis** looks backward. Take the `system` value, the `tools` value, and the messages that precede the named block, and set them next to the versions that were sent when the model generated that block. The difference points to the edit.

**Prevention** protects conversations that haven't started yet. A history is append-only when new messages are added at the end and earlier ones stay as they were. Keeping it that way stops new conversations from failing.

**Recovery** deals with conversations that already carry the edit. Correcting the code leaves the edit in their history, so sending that history again gives the same 400. Two routes get such a conversation moving:

1. Include the `thinking-binding-controls-2026-08-01` beta header and give `thinking.block_binding.prefix_mismatch_behavior` the value `"drop_block"`. Both go on the retry and on each request that follows in the conversation. Claude Sonnet 5.5 and Claude Haiku 5.5 support `block_binding` only with `thinking: {"type": "adaptive"}`.
2. Remove the named block, along with all `thinking` and `redacted_thinking` blocks that come after it, in the same message and in all subsequent messages. Retry, and never add those blocks back.